After a week of test runs, the developer of a podcast show-notes generator wipes the working folder on her server and assumes every trace of those runs is gone. The agent's commands ran on her hardware, after all.

With Claude Managed Agents (beta) and self-hosted sandboxes, the tools execute on her machine while Anthropic runs the agent. A session, meaning one run of an agent in an environment, is a stateful resource, and its transcript persists until she deletes it. Clearing a local directory is not that deletion.

Hosting the sandbox also doesn't qualify the setup for zero data retention (ZDR). Managed Agents is not eligible for ZDR, with one exception: self-hosted Managed Agents under Legacy ZDR. To finish her cleanup, she needs to delete the test sessions' transcripts as well as the files on her server.